**The clickhouse-js-node-rowbinary skill**

`clickhouse-js-node-rowbinary` is a code-generation skill in the ClickHouse Best Practices plugin for Claude. It produces TypeScript/JavaScript code for ClickHouse RowBinary streams, for use with the ClickHouse HTTP server. The skill covers both directions: the generated code reads and decodes RowBinary streams, and it also writes and encodes them. Its description says to use it whenever a user wants to parse or produce such data.